**Architecture decision record: regional Vertex AI endpoint versus the Anthropic-managed platform**

*Context.* Our summarization service calls Claude through a regional endpoint on Vertex AI, which Google operates. The candidate replacement is Claude Models on Google Cloud (Anthropic managed), the Claude API run by Anthropic and reached through a Google Cloud project. Its SDK clients are in beta.

*Question settled first.* The new platform has nothing equivalent to Vertex AI's regional or multi-region endpoints, and its location setting stays `global`. For that reason, the service owner reviews where the data must be located before any code changes. If the answer is inference in the United States only, every request carries this field:

```json
"inference_geo": "us"
```

*Cost consequence.* Requests with that field are priced at a 1.1x multiplier, the same factor that the Claude API applies to US-only inference.

*Decision.* We migrate once that review is finished, in this order:

1. Complete the first-time setup and grant `roles/claude.user`.
2. Replace the Vertex AI client with the platform's own client.
3. Set the project and the workspace ID.
4. In older model IDs, change the `@` in front of the date to a hyphen.

*Effect on design assumptions.* After the move, engineers reason about the service as a Claude API application. Claude API behavior holds unless a platform difference or a feature-availability difference is documented. The feature limits of Vertex AI no longer guide the design, and `AnthropicVertex` is the wrong client for this platform.